# Design note: treat sticky routing as optional

**Context.** Our service uses server-side fallback on the Claude API (beta, `server-side-fallback-2026-07-01`; also in beta on Claude Models on Google Cloud (Anthropic managed)). The API retries a refused request on another model. Through sticky routing, later requests in that conversation that set `fallbacks` can then go directly to the model that answered.

**Decision.** No component assumes which model serves a turn. Each response is inspected instead.

**Reasons.**

- Sticky routing is best effort, and the requested model can come back at any time. Both outcomes need handling.
- Message threads are outside it. A request that continues a thread never begins sticky routing and never uses it. The API might also skip a fallback model on a thread.
- It depends on a stored record, made of the model's ID and a hash of how the conversation starts, without the content. That record isn't written under zero data retention (ZDR) or with customer-managed encryption keys, so such requests are never routed this way.

**Identifying the model.** The top-level `model` names the model that produced the returned message, and a `fallback_message` entry in `usage.iterations` signals that a fallback model ran. A missing `fallback` content block proves nothing, because sticky turns have none. On a streamed sticky turn, `message_start` reports the fallback model, since routing is settled before the stream opens.

**Capacity.** Rate-limit use depends on the path taken. A sticky turn draws on the fallback model's limits alone. Otherwise every attempt that runs, declined or not, counts against its own model. An attempt stopped by a rate limit counts as a single request with no token use. We therefore monitor the limits of the requested model and the fallback model separately.